**Q: commerce-agents storefront-mcp-server: how does a call get from the hosted agent to my systems?**

The hosted shopping agent on Managed Agents sends MCP requests over streamable HTTP to `storefront_mcp_server.py`. That script passes the work to a `StorefrontBackend`, and the backend talks to your own systems. The README in anthropics/commerce-agents draws the path like this:

```
hosted agent  ──MCP (streamable HTTP)──►  storefront_mcp_server.py  ──►  StorefrontBackend  ──►  your systems
```

You host the server yourself, so your commerce data stays behind it. According to the managed-agents README, the agent sees what the server returns per call and nothing else.